**Configuring all of an MCP server's tools together**

A developer who uses tools from an MCP server in the Claude beta Messages API can configure them as one group. Two settings apply across the server's whole set: whether tools are enabled, and `defer_loading`. On a custom `BetaTool`, that flag, when true, keeps the tool out of the initial system prompt until tool search returns it through a `tool_reference`. Per-tool overrides are optional. The type that carries this group configuration is `BetaMCPToolset`.